**Kotlin LSP: target project type**

Kotlin LSP, the Kotlin language server plugin for Claude Code, is optimized for JVM-only Kotlin Gradle projects. Its marketplace listing states this focus directly. The optimization names two conditions together: the Kotlin project uses Gradle, and it targets only the JVM. The plugin itself is powered by JetBrains' official Kotlin Language Server.